"Reasoning lost" is the ranking measure for causes of preserved-thinking breaks in a Claude API harness. It counts the turns of reasoning that each cause costs on models such as Claude Fable 5.2, where editing earlier content invalidates later thinking blocks. Each ranked cause gets its own diff. An applied fix is measured with two figures taken before and after: break share, the share of conversations with a break, and first-break turn, the turn at which a conversation first breaks.